Marisol has just joined a fintech startup as its first infrastructure hire. The organization already exports traces to a collector through an endpoint that was set up earlier, and she wants Terraform to manage that existing setup instead of creating a second one.

The Anthropic Terraform provider supports importing it into an `anthropic_telemetry_destination` resource, which represents an OpenTelemetry destination. With a resource block such as this one in her configuration:

```terraform
resource "anthropic_telemetry_destination" "example_telemetry_destination" {
  endpoint_url = "https://gateway.example.com"
  workspaces   = { all = {} }
}
```

she can run the `terraform import` command with the destination's ID:

```shell
terraform import anthropic_telemetry_destination.example_telemetry_destination '<destination_id>'
```

Here `example_telemetry_destination` is only the example resource name, so Marisol uses the name from her own block. She replaces `<destination_id>` with the destination's unique ID, which has the form `tdst_...`.